**Keeping built-in tools on while switching off the web**

"Do not look anything up online" is currently a line in the prompt of a crossword-checking agent that only needs to read puzzle grids. Its developer would rather turn web access off in configuration.

In Claude Managed Agents (beta), the agent's `agent_toolset_20260401` tool entry has two levels. `default_config` sets the toolset's default configuration, and the `configs` array configures individual tools by name. This TypeScript example turns both web tools off:

```typescript
const agent = await client.beta.agents.create({
  name: "Grid Checker",
  model: "claude-opus-5-6",
  tools: [
    {
      type: "agent_toolset_20260401",
      default_config: { enabled: true, permission_policy: { type: "auto" } },
      configs: [
        { name: "web_fetch", enabled: false },
        { name: "web_search", enabled: false },
      ],
    },
  ],
});
```

Set `enabled` to true on `web_fetch` or `web_search` only when the job needs the web. Under the `auto` permission policy, a tool call can pause for approval. When nobody is watching the run, answer `deny`, and never answer `allow` to every paused call.